Suppose two Anthropic organizations want to keep their Sealed Safety Data in the same AWS account. That arrangement is allowed, but they can't share a bucket or a KMS key, so the account ends up with two of each. Deployment is split the same way: one CloudFormation stack per bucket, or one folder per bucket with Terraform. These are the rules for placing multiple buckets in one account under customer-owned storage on Amazon S3, a feature of the Enterprise Frontier Safeguards (EFS) beta.